**Q: Our repo has Windows line endings and a few files in an old encoding. I'm told the Claude Security plugin's patches leave those bytes alone. True?**

True. Patches from the Claude Security plugin for Claude Code are byte-faithful: the diff that git wrote reaches the patch file, `F<n>.patch`, unchanged. That holds for files with CRLF line endings and for files that are not UTF-8. In the file name, `F<n>` is the finding's id, so finding `F1` produces `F1.patch`. The patch file is written by the script `patch_artifacts.py` from git's raw diff, and no model re-types any diff byte along the way.